**What did Tribe AI build for that big private American company with the coaching team?**

A public Socratic coaching app. Tribe AI CEO Jaclyn Rice Nelson said in Anthropic's case study that the customer, one of the largest privately held companies in America, has a deeply codified set of operating principles governing how it makes decisions. It also has a full team of coaches who push employees to think bigger and take calculated swings. Tribe codified that judgment, which used to be coached individually, in the app, and Nelson called it a way of democratizing access to this way of thinking. She described the next step as under way: "Now we're using Claude to bring that judgment into where work gets done every day, for every employee."